**`timed_out`, `silence`, `run_failed`, `not_json` and `too_much`**

These five words can close Claude Desktop's `main.log` line `[SSH] Whether conversations on <host> may be resumed here:` for a Linux or macOS SSH host; before version 18.19841.0 the line has other wording. `timed_out` and `silence` mean that the host or the launcher took too long to answer. `run_failed`, `not_json` and `too_much` mean that `claude auth status --json` exited with an error, or printed something other than its answer.